**Is the second pass in the claude-quickstarts review crew more than rereading? I think again.md makes the agent execute code.**

That is correct. The `prompts/again.md` file in the pr-review-crew quickstart (anthropics/claude-quickstarts) sends the reviewing agent back over a pull request before it finishes, and part of that pass is execution. For each changed function or branch, the prompt says:

```text
run what you have not run yet, with inputs meant to make the changed code raise
```

The target is whatever the agent has not yet run. The inputs are chosen on purpose to make the changed code raise, which means to throw an exception, so the agent is trying to provoke a failure in the code that the pull request touched.